"One of the men in our trial might tell us his wife is expecting. Does the protocol need to say anything about that?" a site coordinator asks while reading a draft. The pregnancy section (8.3.9) that Anthropic's clinical-trial-protocol skill drafts does address it. Male participants must report a partner's pregnancy that occurs during the study. The pregnancy is reported to the sponsor within 24 hours, and it is followed to its outcome.

The same section handles pregnancy registries, where applicable. If such a registry exists for the study intervention, the participant is given information about it and encouraged to take part, and joining is voluntary. These instructions appear in the Step 4 subskill, `04-protocol-operations.md`, in the anthropics/life-sciences repository.